**Attribute mapping for the Claude SAML app in Google Workspace: what do I map?**

Add one mapping in the Attribute mapping step of the Claude custom SAML app in the Google Admin console. Choose the Google Directory attribute "Primary email" and set the app attribute to `email`. Then click "Finish."

```
Google Directory attribute: Primary email  →  App attribute: email
```

Get this right, because the address Google sends in the `email` attribute at SSO sign-in determines which Claude account the person lands in. The mapping applies to Team plans, Enterprise plans, and Console organizations setting up Google Workspace single sign-on.